**Writing a switch on `stop_reason` for the Claude Messages API. Can `max_tokens`, `stop_sequence` and `tool_use` share one "done" branch?**

Give each its own branch, because they describe three different situations. The `stop_reason` field says why Claude stopped generating:

- `max_tokens`: the output ran into the `max_tokens` limit set in your request and is cut off. Raise the limit or continue the response.
- `stop_sequence`: Claude hit one of the custom strings you passed in `stop_sequences`. The response's `stop_sequence` field tells you which one.
- `tool_use`: Claude is calling a tool that your code has to run, and it needs the result returned.

One exception applies. Requests that enable Resumable Messages (beta) follow that feature's own steps for `max_tokens` and `tool_use`.